An export job or a heavy query may run past the roughly 4 minutes that Claude's code waits for a result. The limit applies to programmatic tool calling, the Claude API feature that lets code in a code execution container (tool version `code_execution_20260120` or later) call a developer's tools, and exceeding it raises a `TimeoutError` in that code. Two measures are recommended against it: implementing timeouts in the application's tool execution, and considering a split of long operations into smaller chunks.